Where does effort go on a Claude API request built in Rust? In the beta Anthropic Rust SDK it is nested in the output config: create an `OutputConfig`, call `effort()` on it, and pass the result to the `MessageCreateParams` builder. Adaptive thinking has a builder method of its own. These two lines are chained before `.build()`:

```rust
    .thinking(ThinkingConfigAdaptive::new())
    .output_config(OutputConfig::new().effort(EffortLevel::High))
```

The methods to remember are `output_config()` for effort and `thinking()` for thinking.